**`paths` and `document_ids` in the Claude browser toolset's `file_upload` input**

`paths` and `document_ids` are the two ways to name files for the `file_upload` action in the Claude Messages API browser toolset. `paths` holds file paths on the browser executor's filesystem. `document_ids` holds references to files the harness has staged, meant for deployments where the browser executor cannot read the caller's filesystem. Each field is an optional array of strings that must contain at least 1 item when given.

```
document_ids: optional array of string or null   (minItems: 1)
paths: optional array of string or null          (minItems: 1)
```